A Claude Messages API request may name a custom skill that its workspace is unable to read at the moment, because the skill was stored under an encryption key state the workspace cannot currently decrypt. In that case `POST /v1/messages` responds with HTTP 409. Client code can detect the situation by checking whether `error.details.error_code` in the response body equals `skill_read_blocked_undecryptable`.